`fps` is the frame-rate field of `setVideoParams` in Zoom's `@zoom/rtms` SDK, the library for receiving RTMS media from Zoom meetings. Its overall range is 1 to 30, but the ceiling depends on the codec. The partner-built Zoom plugin's RTMS SDK quickstart (anthropics/knowledge-work-plugins) sets the maximum at 5 for JPG and PNG and at 30 for H.264. Its own example pairs H.264 with 25.

```javascript
client.setVideoParams({
  contentType: 3,
  codec: 7,          // H.264
  resolution: 2,
  fps: 25,
  dataOpt: 3
});
```